Specialized, high-stakes work and answers that hinge on judgment call for a person to read what the model returned in an eval. Outside those situations, the time and cost of having people review every answer put this approach last in line, after grading by code or by a second model, even though its quality is the highest. Claude Academy's Introduction to Evals course refers to it as human grading.